Claude Sonnet 5 rejects three sampling parameters: `temperature`, `top_p`, and `top_k`. A request to `claude-sonnet-5` that sets any one of them fails with a 400 error, so a single parameter is enough to trigger the failure. The setting is not silently ignored. To get a response from Claude Sonnet 5, a developer leaves all three parameters out of the request.